**Q: What's the basic idea behind the review that proposal-builder shows me once it has drafted a proposal?**

The proposal-builder skill in Anthropic's Small Business plugin (GitHub repository anthropics/knowledge-work-plugins) includes an output template for the review message that the business owner reads before a proposal goes out. The template starts from one premise: an owner checks two things before sending, the price and the scope. Its instruction to Claude is to "Structure the review around that, then get out of the way." The message therefore opens with the total and how it was priced, lists the past jobs behind that number, and then sets out the assumptions and risks the owner should see before approving.